**Compile, launch, and check in a single request**

Checking that a change to a macOS or iOS app works usually means building it, opening it, and trying the controls by hand. Claude Code can do all three from one prompt, for example "Build the MenuBarStats target, launch it, open the preferences window, and verify the interval slider updates the label." The build goes through `xcodebuild`, after which Claude starts the app, operates the interface, and tells you what it observed. The GUI steps rely on computer use, enabled as `computer-use` in `/mcp` on macOS and in public beta for Team and Enterprise plans.